**Q: How big is the discount when Claude reads from the prompt cache? I keep seeing different percentages quoted.**

Several percentages are right, because the discount varies by model. A cache hit, meaning a read of a stored prompt prefix, is priced as a multiple of the model's base input price:

- **0.025x:** Claude Fable 5.2, Claude Mythos 5.2, Claude Fable 5.1 and Claude Mythos 5.1.
- **0.05x:** Claude Opus 5.6, Claude Opus 5.5, Claude Sonnet 5.6 and Claude Sonnet 5.5.
- **0.1x:** all other models. This is the standard multiplier.

Family names are a poor guide. Claude Fable 5 and Claude Mythos 5 stay at 0.1x even though their 5.1 and 5.2 successors get 0.025x. With the same $10 base input rate, a million cached tokens cost $1 on Fable 5 and $0.25 on Fable 5.1.